# Finding duplicate transactions in the month-end-prep skill

The month-end-prep skill belongs to Anthropic's Small Business plugin (GitHub repository anthropics/knowledge-work-plugins) and guides Claude through a month-end reconciliation of a business's books. Its fourth step searches the month's register, the ledger's record of transactions, for charges or deposits that were probably entered twice.

A transaction is flagged as a suspicious duplicate only when three tests all pass. The amounts agree within 0.01 in the business's currency, the vendor or customer name is the same, and the two postings fall within 5 calendar days of each other. Claude shows each flagged pair to the user, and the user decides whether it is legitimate, such as a recurring weekly subscription, or a real duplicate to void.

What gets scanned depends on what the ledger holds. QuickBooks offers a transaction list, and split rows in it are first grouped by transaction id. Xero needs a different approach, since a bill keyed twice produces two unpaid documents and no bank line. The scan there covers bills and invoices instead of bank lines, looking for the same contact and the same total within 5 days, with both unpaid or one paid inside the window. Zoho Books follows the same pattern, with invoices and expenses scanned as documents.

The skill describes the 5-day window as "a filter, not a guarantee." It catches a charge keyed twice without burying the owner in recurring weekly bills, but a real double payment made three weeks apart gets past it. For that reason Claude is told to state what was scanned ("repeats within 5 days") and, when the owner is suspicious of a particular vendor, to widen the window for that vendor rather than call it clean.